**Q: Which download failures should `download_cli.py` in claude-agent-sdk-python retry, and which should it give up on straight away?**

The repo's `verify` skill tests three cases with a stub `curl` whose output and exit code come from the variables `CURL_BODY` and `CURL_EXIT`. If the downloaded body is an HTML error page or is empty, the body check refuses it and nothing is retried. If `curl` is missing, which you simulate by emptying `PATH`, the script fails fast in a single attempt. A genuine transient failure, simulated with `CURL_EXIT=22`, is still retried, across 3 attempts. For the empty body, the skill also warns that an empty `CURL_BODY` falls back to the stub's default, so that case needs a separate stub.